An agritech startup is budgeting an agent that drafts season-long irrigation schedules. Claude Sonnet 5 writes the schedules and occasionally asks a stronger model for direction, and the finance lead wants to know which price applies to those consultations.

This setup is the advisor tool in the Messages API, in beta under the header `advisor-tool-2026-03-01`. The model doing the task is the executor, and the model it consults is the advisor, named in the tool's `model` parameter:

```json
{"type": "advisor_20260301", "name": "advisor", "model": "claude-opus-5-6"}
```

Every advisor call is charged at the rates of the model named there, `claude-opus-5-6` in this case, while the bulk of token generation happens at executor rates. The choice of ID is also restricted: the advisor has to form a valid pair with the executor. `claude-sonnet-5` with `claude-opus-5-6` is one such pair, and the team should check compatibility before changing either model.